Growing an assistant from one tool to three does not require restructuring a Claude API application that already has a working conversation loop and tool router. In the Python reminder example of the Claude Academy course "Building with the Claude API", `add_duration_to_datetime` and `set_reminder` join `get_current_datetime` through two new entries in the tools list of `run_conversation` and two new `elif` cases in `run_tool`. The existing flow carries the newcomers as it carried the first tool. This modularity comes from the four-step pattern for adding tools: function, schema, tools list entry, router case.